**Where the `Claude-Session` line in a commit comes from**

Commits made in a Claude Code cloud session can carry a git trailer reading `Claude-Session: <url>`, which links the commit to its session. It appears because Claude Code instructs Claude to add the trailer when committing in a cloud session. If you don't want Claude to receive that instruction, choose a settings file the session reads and give `attribution.sessionUrl` the value `false`.